To tell whether code that Claude ran in the Claude API's sandboxed code execution container succeeded or failed, check `return_code`. That value belongs to the `bash_code_execution_tool_result` block, which also carries the output of the run. The outcome of a file operation, such as creating, viewing or editing a file, is reported under a different block type, so look for `text_editor_code_execution_tool_result` in that case.